Ephemeral mode is the no-server path of Tier 1, Local Docker, the local hosting setup for the Claude Agent SDK research agent in Anthropic's claude-cookbooks repository. It runs one prompt in one process and then exits. The repository describes it as good for job-shaped work, with batch processing and one-off analysis as the examples, where there is no conversation to resume afterward.